Mei joined a marketing department last month. She keeps hearing that coworkers have made useful things with Claude and shared them, but she doesn't know where to look. She would rather extend a teammate's work than start from nothing.

What her coworkers share are Claude artifacts, and Anthropic announced a new Explore page for finding them. The Explore page helps a team find what coworkers share, and the announcement's title gives the purpose: "Find and build on artifacts your coworkers share." For Mei, that means looking at Explore to discover a colleague's shared artifact and then building on it. The same update includes a second piece, a public page for ideas, which she can turn to when she wants inspiration in addition to her team's shared work.